**Why a custom HTTP handler sees non-ASCII UTF-8 bytes in the Anthropic C# SDK**

A custom HTTP handler that once saw `\uXXXX` sequences in request bodies and now receives non-ASCII UTF-8 bytes is seeing a memory optimization for large image and PDF requests. Most non-ASCII text, backticks and the characters `+`, `<`, `>`, `&` and `'` lost their escaping, except in bodies the SDK rewrites, with no change to what the JSON means. On models and unions, `GetRawText()` output followed suit while `ToString()` output stayed as it was. This shipped on 2026-11-17 in release 13.10.0 of the Anthropic C# SDK.